**Which key do I need to change the IP allowlist in a Claude Enterprise organization?**

I'm new to administering Claude Enterprise, and I've been asked to automate edits to the list of IP ranges we allow. What credential should the script use?

**Answer:** Use an organization-level Admin API key that has the `write:ip_allowlist` scope. That is the credential the beta Replace IP Allowlist endpoint (`POST /v1/organizations/ip_allowlist`) accepts in a Claude Enterprise organization, and both parts matter: the key is at the organization level, and it carries that scope. Claude Console organizations accept a different, longer set of credentials, so don't copy a Console setup. The script must also send `anthropic-beta: admin-ip-allowlist-2026-10-22` on each request.